**`PARTIAL` return in estate-and-tax-brief: retry to fill the gaps?**

Never. The estate-and-tax-brief skill in the Claude for Financial Advisors plugin uses a `PARTIAL` return as far as it goes. Fields the read filled go into the brief as returned, and each field it didn't fill carries a "— pending [system]" marker together with the reason the read gives. A second attempt wouldn't help, because a read stops at `PARTIAL` in only two situations. One is where continuing would take a write, and no read in this skill makes writes. The other is where every call it made returned an error, which a second read would only meet again.